**Testing a memory handler against blank storage**

A good first test for custom memory code is a request to list the root when no file has been saved. Claude 4 and later models check their memory directory before starting a task, so the case comes up with a new store, and it should succeed. For a reference, look at the version that has the root already created when Claude first calls and that answers with the list header and a single line giving the empty directory's size and path. That is `BetaLocalFilesystemMemoryTool`, included in the Python and TypeScript SDKs for the Claude API memory tool.